**Q: What does the Python loop for claiming self-hosted Managed Agents sessions look like, and which credential does the client use?**

The client authenticates with the environment key, read from `ANTHROPIC_ENVIRONMENT_KEY` and passed as `auth_token`. In the Python SDK for Claude Managed Agents (beta), you then iterate over the poller with `async for` and start one sandbox per item. Items have the type `BetaSelfHostedWork`.

```python
import asyncio
import os
from anthropic import AsyncAnthropic
from anthropic.types.beta.environments import BetaSelfHostedWork

async def launch_container(work: BetaSelfHostedWork) -> None:
    ...  # start your sandbox here

async def main() -> None:
    environment_key = os.environ["ANTHROPIC_ENVIRONMENT_KEY"]
    environment_id = os.environ["ANTHROPIC_ENVIRONMENT_ID"]
    async with AsyncAnthropic(auth_token=environment_key) as client:
        async for work in client.beta.environments.work.poller(
            environment_id=environment_id,
            environment_key=environment_key,
            auto_stop=False,
        ):
            await launch_container(work)

asyncio.run(main())
```

The key appears twice, on the client and in the poller call. It stays in this host process.